Tens of nearly identical skills, unreviewed workflows adopted by teams that believe someone tested them, and sensitive data opened up through an organization-wide project share are all forms of sprawl. In Claude Enterprise, sprawl is the flip side of letting members share customizations, the same ability that lets one person's skill spread a team workflow more uniformly, often with gains in speed and quality. Governance, deciding who may make and scale customizations, keeps that spread deliberate.